`acceptEdits` is a Claude Agent SDK permission mode that approves the agent's file edits without a prompt. It is written `permission_mode="acceptEdits"` in Python and `permissionMode: "acceptEdits"` in TypeScript. It can be combined with file checkpointing, so that edits are accepted automatically while the SDK tracks them for a possible rewind:

```python
options = ClaudeAgentOptions(
    enable_file_checkpointing=True,
    permission_mode="acceptEdits",
    extra_args={"replay-user-messages": None},
)
```